An escape-room venue caps each session at ten players. Its developer has handed the tool loop over to the SDK and now cannot find anywhere in the booking function to mark an oversized group as a failure.

There is no flag to set. Under the beta tool runner in the Claude Python SDK (`client.beta.messages.tool_runner()`), a function decorated with `@beta_tool` reports failure by raising an exception. In a hand-written loop the developer would add `is_error`, the flag that tells Claude a tool call failed, to the result. The runner performs that error wrapping internally.

```python
import json
from anthropic import beta_tool

@beta_tool
def book_session(title: str, attendees: list[str] | None = None) -> str:
    """Book an escape-room session.

    Args:
        title: Session title.
        attendees: Email addresses to invite.
    """
    if attendees and len(attendees) > 10:
        raise ValueError("Too many attendees (max 10)")
    return json.dumps({"status": "created", "title": title})
```